An admin at a refugee sports charity hesitated to turn on the Google Drive connector because she pictured an intern asking Claude to open the leadership team's folder.

With Claude connectors, which let Claude read from linked systems, Claude sees only what the user has access to. Each person signs in to the connected tool with their own account, so if the intern can't open a file in Drive, Claude can't open it for them. Making a connector available doesn't hand Claude anyone's login.

Two exceptions exist, and an organization sets both up on purpose. A custom connector, one built by an IT team or vendor, that uses a single shared login reaches whatever that login can access. With enterprise-managed authorization, IT authorizes a connector once for everyone.